`terraform import` is the command that brings an existing deployment into the `anthropic_beta_deployment` resource of the Anthropic Terraform provider, which is in public beta. A deployment is a configured instance of an agent, bound to an environment, credentials, initial events and an optional schedule. The command takes the resource address followed by the deployment's ID:

```shell
terraform import anthropic_beta_deployment.example_beta_deployment '<deployment_id>'
```

Here `example_beta_deployment` is only the sample resource name, and `<deployment_id>` stands for the ID of the deployment being imported.